**Holding Claude Code to built-in defaults while keeping telemetry**

Oksana maintains the developer tooling for a game studio. She wants Claude Code on the build machines to stick to the defaults that ship with the installed version and not pick up remotely fetched switches. She had considered shutting off telemetry to get there, but she wants telemetry to stay on.

Claude Code 2.1.319 (November 6, 2026) added an environment variable that separates the two concerns: `CLAUDE_CODE_DISABLE_FEATURE_FLAGS`. Feature flags are the switches Claude Code fetches; setting this variable stops that fetching and leaves telemetry running. From then on, every flag uses its built-in default.

Oksana sets the variable on each build machine. Because it arrived in 2.1.319, she first confirms the installed version:

```
claude --version
```